`limit=1000` does not cap a Claude Academy enrollment listing at 1,000 records in Anthropic's Python SDK. It sets the size of each page, and iterating over the result of `client.organization.academy.enrollments.list(...)` fetches further pages automatically as they are needed. An enrollment is one member's record in one course, and this Admin API call is for Claude Enterprise organizations without HIPAA readiness enabled.

```python
client = anthropic.Anthropic()

enrollments = client.organization.academy.enrollments.list(
    order_by="updated_at", order="asc", limit=1000
)
for enrollment in enrollments:  # continues past the first page
    print(enrollment.id)
```